# Claude Managed Agents: questions people ask before adopting it

**What is it, and is it generally available?**
Claude Managed Agents is Anthropic's offering for creating autonomous agents. Its status is beta, and its beta header is `managed-agents-2026-04-01`.

**Where can I run it?**
Four platforms carry it, each in beta: the Claude API, Amazon Bedrock, Claude Platform on AWS, and Claude Models on Google Cloud (Anthropic managed).

**Which models can an agent use?**
Twenty model IDs are supported:

- Fable: `claude-fable-5-2`, `claude-fable-5-1`, `claude-fable-5`
- Mythos: `claude-mythos-5-2`, `claude-mythos-5-1`, `claude-mythos-5`, `claude-mythos-preview`
- Opus: `claude-opus-5-6`, `claude-opus-5-5`, `claude-opus-5`, `claude-opus-4-8`, `claude-opus-4-7`, `claude-opus-4-6`, `claude-opus-4-5-20251101`
- Sonnet: `claude-sonnet-5-6`, `claude-sonnet-5-5`, `claude-sonnet-5`, `claude-sonnet-4-6`
- Haiku: `claude-haiku-5-5`, `claude-haiku-4-5-20251001`

**What do I need first if I call the Claude API directly?**
You need a Claude Console account. Sign up at https://platform.claude.com/, or sign in if you already have one. Anthropic's getting-started examples for Managed Agents are written for the Claude API and assume this starting point.

**My company uses Claude Platform on AWS. Do the same steps apply?**
No. Follow the setup steps for Claude Platform on AWS, read how requests are made on that platform, and adapt the Claude API examples to it.

**Is Google Cloud handled the same way?**
Yes. On Claude Models on Google Cloud (Anthropic managed), that platform's own setup steps replace the Claude API ones, and you adjust the examples to match how requests are made there.